The chief operating officer of a regional bank has budget for one AI project and five department heads pitching ideas. Some proposals are inventive, but few colleagues see the problems behind them as pressing, and none comes with a way to judge success.

Anthropic's article "Building AI agents for financial services," published on October 30, 2025, offers a way to choose. It says that the best agent initiatives begin by targeting the things that everyone already agrees need fixing. It also says that clear metrics "make all the difference," for two reasons: they show whether the solution actually works, and they help build momentum for wider adoption. Applying this, she would favor the proposal that addresses a widely acknowledged problem and ask its sponsor to define clear metrics before any AI agent is built.